At an asset manager, the analysts already run post-earnings reviews through a Cowork plugin on their own machines. The platform engineer has been asked to run the same review behind the firm's workflow engine, and he does not want to maintain a second version of the prompts.

The directory he needs is `managed-agent-cookbooks/earnings-reviewer` in Anthropic's `anthropics/financial-services` repository. It is the Managed Agent cookbook for `POST /v1/agents`, and it uses the same source as the `earnings-reviewer` Cowork plugin. According to the repository, every agent ships in two ways, as a Cowork plugin and as a Claude Managed Agent template. Each cookbook directory is a deploy manifest that references the canonical system prompt and skills of the matching plugin, so there is one source of truth for both surfaces.